**Before I estimate an integration, I want an inventory. What kinds of objects does the Claude Managed Agents SDK let me work with?**

There are fifteen resources, all under the `beta` namespace (`client.beta.*` in Python and TypeScript, `client.Beta.*` in Go), since Managed Agents is in beta. Grouped by purpose:

- **Agent definitions:** agents and agent versions
- **Environments:** environments and environment work, the latter for self-hosted setups
- **Sessions:** sessions, session events, session threads and session resources
- **Deployments:** deployments and deployment runs
- **Vaults:** vaults and credentials
- **Memory:** memory stores, memories and memory versions

Many of these are nested under a parent. Credentials, for instance, are at `vaults.credentials` and threads at `sessions.threads`. If you're estimating for Go, note that the Go method names for deployments and deployment runs are not yet documented.